**What slash commands does the Ory Agent Plugin add?**

The Claude marketplace listing for the Ory Agent Plugin, Ory's plugin for Claude Code, shows three slash commands:

```
/local-up
/local-down
/temporal-up
```

These three commands are listed separately from the plugin's skills, which have names such as ory-auth-setup, ory-build-agent and ory-local-dev. They are also separate from its hooks, such as PreToolUse and SessionStart, which run at set moments around tool calls and sessions. Alongside /local-up, /local-down and /temporal-up, the plugin includes an MCP server called Ory Claude MCP.